`rbac_group_id` is an optional response field of the Claude API's beta List User Activity endpoint, `GET /v1/organizations/analytics/users`. It carries the tagged identifier of a role-based access control (RBAC) group, in the form `rbac_group_...`, spelled the same way as in the spend-limits API. Rows include it only when the request grouped by `rbac_group_id`, as in:

```
GET /v1/organizations/analytics/users?group_by[]=rbac_group_id
```

The endpoint is available on a Claude Enterprise plan to API keys with the `read:analytics` scope.